**Telling advice apart from subagent reports**

Guidance from an advisor model and reports from specialist subagents both reach a Claude Managed Agents (beta) coordinator's event stream as `agent.thread_message_received`, so the event type alone does not identify the sender. The distinguishing field is `from_agent_name`. A specialist's report carries that specialist's name, such as `pricing_modeler`. Advice comes from the brief thread that represents the consultation, and its sender name is `anthropic.advisor`. A Python check for an event `ev` looks like this.

```python
def is_advice(ev):
    return (
        ev.type == "agent.thread_message_received"
        and ev.from_agent_name == "anthropic.advisor"
    )
```